**Q: Our company is on Claude Enterprise and the Cowork option is gone. How do I tell Claude that I want it to run a full task now?**

You don't have to tell it. In unified Claude, the Claude Enterprise experience that combines chat and Cowork, Cowork is part of every conversation, so there is no separate place to open. Start a conversation and ask for what you need. Claude decides whether the request calls for a quick answer or a bigger task. If you ask something short, you still get a quick answer. When the request needs code or files, such as a memo built from a spreadsheet, Claude does the work and returns a finished document, analysis or deck for you to review.